For each custom cabinet order, a furniture workshop wants a cut list and then an assembly manual built from it. To save time, its developer placed both goals in the request that creates the session, and the whole request failed with a 400.

Claude Managed Agents (beta) runs one outcome at a time. An outcome is a goal plus a rubric, sent as a `user.define_outcome` event, and more than one of them in the `initial_events` array rejects the create call. Multi-stage work is handled by chaining:

1. Send `user.define_outcome` for the cut list.
2. Watch the stream for that outcome's terminal `span.outcome_evaluation_end`, whose `result` is `satisfied`, `max_iterations_reached`, `failed` or `interrupted`.
3. Only then send `user.define_outcome` for the manual.

History is retained across chained outcomes, so the second stage follows on from the first. A chained outcome gets a 400 while the session is at `requires_action` or `budget_reached`.